**Q: Cleanup day. I want to see a workspace's working Claude API keys, then disable an old one and mark it in its name. Is that two updates?**

A single update covers both changes. The Admin API monitors and manages keys under `client.organization.api_keys` in the Python SDK. `list` filters by `status` and `workspace_id`, and `update` accepts a new `status` and `name` together:

```python
import anthropic

client = anthropic.Anthropic()

for api_key in client.organization.api_keys.list(
    limit=10, status="active", workspace_id="wrkspc_01JwQvzr7rXLA5AGx3HKfFUJ"
):
    print(f"{api_key.id}: {api_key.name} ({api_key.status})")

updated = client.organization.api_keys.update(
    "apikey_01Rj2N8SVvo6BePZj99NhmiT", status="inactive", name="New Key Name"
)
print(updated.id, updated.name, updated.status)
```

The `update` call deactivates and renames the `apikey_...` key at once. The `workspace_id` filter excludes organization-scoped keys, which can work in several workspaces, so list without it to review those as well.